The outreach-composer skill in Anthropic's Small Business plugin recommends sending windows on the principle of sending when the recipient reads, not when it is convenient to queue. For trades and field services, the best window is 6–8 am or after 5 pm. For office and professional services, it is 8–10 am Tuesday to Thursday. Retail and hospitality are best reached mid-morning, with weekends avoided entirely. Healthcare practices are best reached early in the morning before the clinic opens. For every audience, the skill says to avoid Monday morning and Friday afternoon, since neither gets read.